**My system prompt is static and my tool names never change, yet reasoning still gets dropped between turns. One tool description lists the currently open files. Could that be it?**

Yes, a live listing is enough. With preserved thinking on the Claude API (Claude Fable 5.2 and Claude Haiku 5.5 are among the models that have it), `thinking` blocks are checked against the tools of the conversation that produced them. Stable names don't suffice: each tool's description and schema text must remain frozen for the whole conversation.

Look for anything regenerated inside a description, including a refreshed token, a date, a live listing like your file list, or a version string. Each counts as a re-render. Store the `tools` array as first sent, replay it, and deliver changing information in new appended messages.